When a chat in the unified Claude experience carries on in a cloud session, a Claude Enterprise reviewer still receives one chat from the Compliance API. To see which tool Claude called there and with what arguments, the reviewer reads `name` and `input` on the `tool_use` blocks in a message's `content`. The output of each call, and sometimes connector text kept in a file, sits in a `tool_result` block, which `tool_use_id` ties to its call. Documented exceptions apply to what is returned.